Sometimes the frontier orchestrator of a Managed Agents team replies straight from what it already knows and never hands anything to its cheap workers. The run then costs a frontier round-trip with nothing gained from the two-model setup. Such runs are easy to spot in the Claude Cookbook orchestrator-pattern notebook, because their printed output lacks any `[spawn]` lines.